**List Slack Channels and List Slack Workspaces: parameter names per language**

List Slack Channels requires the workspace parameter and uses the channel parameter to find one channel. List Slack Workspaces is filtered by the workspace parameter. Both belong to the beta Claude Tag API (Claude Enterprise only), and the values are Slack's own IDs.

| Parameter | Java | PHP | C#, Go |
| --- | --- | --- | --- |
| `slack_workspace_id` | `slackWorkspaceId` | `slackWorkspaceID` | `SlackWorkspaceID` |
| `slack_channel_id` | `slackChannelId` | `slackChannelID` | `SlackChannelID` |